**Q: We use Claude Models on Google Cloud, the Google managed option, and everything sits in one project today. What changes when we start offering Enterprise Frontier Safeguards to customers?**

Your end customers need to be served from a separate project. The general rule for Enterprise Frontier Safeguards (EFS) is an external organization kept apart from the one you use internally, but on Claude Models on Google Cloud (Google managed) a separate project fills that role instead.

You don't need a project per offering type. If you have both promptable and non-promptable offerings, they can share the customer-serving project. Should one of those offerings be non-promptable, check with your account team on which requirements apply before you create any user profiles for it, since it runs on a cloud platform.